**I'm new to auxi. When I look at its Claude plugin, should I expect to see tools named for bios, tombstones and assets?**

Yes, several. The auxi plugin connects Claude to an open PowerPoint presentation, and its listed tools include `get_asset_folders`, `get_bio_filters`, `get_tombstone_filters`, `insert_asset` and `insert_bios`. Two more on the list are `executive_summary` and `find_features`. The plugin's stated capabilities include inserting team bios, deal tombstones and slides from your organization's content library. Keep in mind that those insertions require an admin to have set up the content library in auxi, and that the plugin as a whole needs an active auxi license and the auxi add-in installed, running and signed in.